**I log usage for every Claude call, and I assumed that streaming in Java leaves me with only the text. Do I lose the usage and the reason the reply stopped?**

No, both are available. When you feed the stream events into `MessageAccumulator` from the Anthropic Java SDK (`com.anthropic.helpers.MessageAccumulator`), the message it assembles carries four things: the content, any tool calls, the stop reason and the usage. Text is only one part of it.

```java
MessageAccumulator accumulator = MessageAccumulator.create();
try (StreamResponse<RawMessageStreamEvent> streamResponse = client.messages().createStreaming(params)) {
    streamResponse.stream().forEach(accumulator::accumulate);
}
Message message = accumulator.message();
```

Do your logging from `message` after the `try` block, because `accumulator.message()` throws if the stream wasn't read to its end. For streams opened with `client.beta().messages()`, `BetaMessageAccumulator` is the class to use.